Three different refusals are possible when an organization that uses a customer-managed encryption key (CMEK) adds to a Claude Tag Bundle: `400` `cmek_operation_unsupported`, `400` `cmek_not_ruled_out`, and `403` `compliance_configuration_restricted`. Its remove-only requests to the Claude Tag API, a beta for Claude Enterprise organizations only, can also draw a `403`. Removal stays open to an organization that is only approved for CMEK, or has a setup in which Anthropic cannot rule out such a key, and its additions fail with one code, `cmek_not_ruled_out`, at status `400`.